**Can self-hosted Claude Managed Agents use mutual TLS for the assertion callback but a client secret for the OAuth token endpoint?**

It can, since the `oauth_exchange` supplier configures each endpoint on its own. The callback uses `inference.credentials.assertion.auth.type`, which is required and is `mtls` or `bearer_file`. The token endpoint uses `inference.credentials.exchange.auth.type`, and setting `exchange.auth` makes `inference.credentials.exchange.client_id` required. This excerpt shows only the authentication and trust keys:

```yaml
inference:
  credentials:
    assertion:
      auth:
        type: mtls
        cert_file: /certs/client.pem
        key_file: /certs/client-key.pem
        ca_file: /certs/callback-ca.pem
    exchange:
      client_id: cma-server-client
      ca_file: /certs/token-ca.pem
      auth:
        type: client_secret_basic
        secret_file: /run/secrets/client-secret
```

Trust is split the same way. Each `ca_file` points to a PEM file of certificate authorities trusted for that endpoint. Note the nesting: one is under `assertion.auth`, the other directly under `exchange`.